Mei, a backend developer who takes on-call shifts, asks what a test on an old incident actually involves, since everyone already knows how it ended.

In Phase 3 (Validate), the `oncall-setup` skill of Anthropic's oncall-kit limits the input. For each held-out incident, meaning a resolved incident set aside to test the drafted playbooks, Claude is told to take only the triggering alert or first message. It then runs the kit's `triage` skill as if the incident were live, in read-only fashion, and produces the diagnosis it would have posted. Long-running holdouts need a second output: the >30-minute update. That update is graded against the story-so-far spec in triage step 6a, so for a lengthy outage Mei's team judges more than the diagnosis alone.